**Q: Prerequisites for the OpenShell sandbox quickstart for Claude Managed Agents?**

The host check in this anthropics/claude-quickstarts walkthrough has five items. You need Docker 28 or later, `jq` 1.6 or later, and the `ant` CLI 2.0 or later. The command `ant auth status` must show a login. On Linux, the kernel must be 6.2 or later. These commands check each one:

```sh
docker version --format '{{.Server.Version}}'   # 28 or later
jq --version                                    # 1.6 or later
ant --version                                   # 2.0 or later
ant auth status                                 # shows a login
uname -r                                        # Linux: 6.2 or later
```

The host check is step 1, and it comes before installing NVIDIA OpenShell itself. For any other doubt about the host, the walkthrough points to OpenShell's support matrix.